Admin API coverage on Claude Platform on AWS has notable gaps. The endpoints for members, workspace members, invites, API keys and rate-limit reports are unavailable. So are both legacy reports, `GET /v1/organizations/usage_report/messages` and `GET /v1/organizations/cost_report`. Workspace endpoints themselves do work there, even though workspace member endpoints don't, and the newer usage and cost analytics endpoints (beta) are supported.